**Prefill and sampling parameters on Claude Fable 5.2**

*My usual trick is to start the assistant turn with a few characters to steer the format, and I set `temperature` low. Does that carry over to Claude Fable 5.2?*

It doesn't. Writing the opening of the assistant message yourself, known as prefilling, causes a 400 error on Claude Fable 5.2 and on Claude Mythos 5.2. The restriction isn't new, since Claude Fable 5.1 rejects prefill too. Put your formatting requirements in the system prompt as instructions.

Drop the sampling settings as well. Messages API requests to either model should leave out `temperature`, `top_p`, and `top_k`, the same advice that applies to Claude Fable 5.1.